To have an Anthropic SDK send Claude requests through an HTTP client of your own, supply it while constructing the SDK client. The name to use depends on the language. Go developers pass `option.WithHTTPClient()`, and Java developers use `ClientOptions.builder().httpClient()`. In PHP the replacement goes in as `requestOptions: ['transporter' => $httpClient]`. TypeScript takes it through `fetch`, C# through `HttpClient`, and Python through `http_client`. This approach doesn't apply to the Ruby SDK.